**If I attach the wrong Cloud KMS key to a Claude Platform workspace, I can just pick another from the list later, right?**

No. Attaching a customer-managed encryption key (CMEK) is irreversible. The key can't be taken off the workspace or swapped for a different one, and if it is ever deleted, Anthropic has no way to recover the data it protects. Double-check both the workspace and the key before you confirm.

The sequence in the Claude Console is:

1. On the Data retention page, choose the workspace from the dropdown menu at the top.
2. Select the key under **Encryption key** and click **Save**.
3. Tick the checkbox stating that you have read the CMEK documentation, then click **Confirm**.